**Keeping Claude out of the comment thread on a published page**

A product manager named Devon shares a roadmap page that Claude Code published for him. His colleagues debate priorities in the comments, and he wants that discussion left to the people on the team, with Claude neither following it nor answering.

The page is an artifact, and `CLAUDE_CODE_ARTIFACT_COMMENTS` is the environment variable for this. Setting it to `0` does two things: Claude Code stops watching for comments on an artifact, and the `Artifact` tool stops reading comments and replying to them.

```json
{
  "env": {
    "CLAUDE_CODE_ARTIFACT_COMMENTS": "0"
  }
}
```

Devon puts this in `~/.claude/settings.json`, so it applies every time `claude` runs. The variable needs Claude Code v2.1.221 or later. When `CLAUDE_CODE_DISABLE_NONESSENTIAL_TRAFFIC` has already turned artifacts off, setting it changes nothing.